Reporters move between desks often at a regional newspaper chain, so a developer wrote a sync that keeps Claude Enterprise groups in step with the staff directory. After a version bump, the sync believes that every group has no roles, and it can't match members to groups.

Both symptoms come from API version `2026-10-21`, which newer SDK and CLI releases send by default. RBAC (role-based access control) group responses for create, list, retrieve and update return `role_ids` and no longer include `roles`. RBAC group member responses for list, add and remove return `rbac_group_id` and no longer include `group_id`. No error reports either removal.

The fix is to read `role_ids` and `rbac_group_id`. In the Python SDK, groups are under `client.beta.organization.rbac_groups`. Claude Enterprise organizations call them with a scoped key that the primary owner creates in claude.ai, not an `sk-ant-admin` key.